**Questions about scope: who follows the ZDR workspace setup, and who asks first**

*Our company wants to offer zero data retention (ZDR) on Covered Models to eligible customers of our Claude-based product. We use Enterprise Frontier Safeguards (EFS). Do we create separate workspaces in the Claude Console by the same steps?*

No. The separate-workspace steps are for Legacy ZDR. The developer docs describe how to set up EFS.

*Our organization doesn't have Legacy ZDR. Can we create a workspace and start sending requests?*

Ask your Anthropic account team before any traffic goes through a new workspace. A platform that signed a separate ZDR addendum for its customers needs to have the same conversation first.

*We reach Claude through a cloud platform. When do we accept the Platform Zero Data Retention terms?*

After you have contacted your Anthropic account team, not before. There is also a second waiting point: eligible traffic moves only once the team has confirmed that ZDR is on.

*We run on Amazon Bedrock. What takes the place of workspaces?*

AWS accounts do. Give each group (eligible customers, all other customers, and internal usage) its own AWS account, then send the account IDs to your Anthropic account team.

*Does Google Cloud work the same way?*

For Claude Models on Google Cloud (Google managed), the unit is a Google Cloud project: one per group, with the IDs sent to your Anthropic account team. The Anthropic managed offering uses workspaces instead.